An `onPress` handler that calls `$.store.get` before it writes picks up changes made by other local Claude Code sessions running the same mod. Those sessions share one `$.store`, so the handler starts from the number stored at the moment of the press. If a second session has pressed its own counter button three times since this session started, the next press here both shows and saves a count that includes those three. A press elsewhere that lands between this handler's `get` and `set` is the exception and gets overwritten.